**The Connect button in a tunnel test**

**Connect** is the button a member of your organization clicks, in their claude.ai connector settings, to sign in to a connector before testing a Claude Enterprise MCP tunnel. After signing in, the member asks Claude to use one of the connector's tools. Run this test once the MCP server has a connector, since `relay authenticated` lines in the tunnel client's log can't confirm that the domain and certificate are correct. Research preview tunnels support these test instructions on release 3.0.0 or later.